**What Anthropic records when Claude Code fetches console settings**

A developer's Claude account ID, the time, and the Claude Code version are included in the record that Anthropic makes when Claude Code in the terminal fetches Enterprise Admin Console settings. The recording happens while usage analytics is turned on. The fetch itself works the same way every time: Claude Code presents the token from the developer's sign-in to the organization, and the settings that apply to that developer come back. The host on the other end of this exchange is `api.anthropic.com`.